`url` and `git-subdir` are the plugin source types that can point to a private GitLab project under organization sync, the claude.ai feature that distributes plugins from a marketplace repository. On a Team or Enterprise plan, such a source can be private when it's on the same GitLab host as the marketplace repository. On gitlab.com, it must also be under the same top-level group or user namespace as the marketplace repository. GitLab configurations are in public beta.